**For years my AWS model strings ended in a date and `-v1:0`. Should I write the Claude Haiku 5.5 one the same way?**

Drop that ending. On Amazon Bedrock the Claude Haiku 5.5 IDs carry no date and no `-v1:0`, and the exact string depends on the endpoint:

| Endpoint | Claude Haiku 4.5 | Claude Haiku 5.5 |
| --- | --- | --- |
| `bedrock-runtime` | `global.anthropic.claude-haiku-4-5-20251001-v1:0` | `global.anthropic.claude-haiku-5-5` |
| `bedrock-mantle` | `anthropic.claude-haiku-4-5` | `anthropic.claude-haiku-5-5` |

Your format suggests that you use `bedrock-runtime`. On that endpoint, both Claude Haiku 4.5 and Claude Haiku 5.5 also accept a regional prefix in place of `global.`. Before switching, check AWS's model card for Claude Haiku 5.5, which lists the regions where each Bedrock endpoint serves the model.